**Recording a fallback transition in message history**

To carry a fallback transition from an earlier response into the next call to the Claude API's beta `POST /v1/messages`, you return a content block naming both hops by `model`: one under `from`, one under `to`. Its `type` is `"fallback"`. The response's `trigger` value may be copied along unchanged or left off, as the field is optional; the server ignores whatever it holds, and either an object of any shape or `null` passes. Replace the placeholders with the values from the response.

```json
{
  "type": "fallback",
  "from": {"model": "<from model>"},
  "to": {"model": "<to model>"}
}
```